**Chat and session tags: covered work and counting rule**

Three kinds of work can carry chat and session tags when they aren't part of a claude.ai project: chats, Claude Code sessions and Cowork sessions. In a Usage and Cost Analytics API report that includes these tags, each such chat or session adds its usage to the value it carries. Anything used within a project goes to the project's value instead. These reports are a beta feature for eligible Claude Enterprise organizations.